**How to connect an AI agent to the TestDino MCP server**

TestDino hosts a remote MCP server that lets an AI coding agent work with a team's TestDino test data. These steps follow TestDino's quick start.

**1. Check the requirements.** You need an MCP-compatible client, and any such client qualifies. You also need a TestDino account with workspace access to a project. The connection is remote MCP over HTTPS at `mcp.testdino.com`. Authentication is OAuth 2.1, which here means signing in with your TestDino account.

**2. Add the server to the agent's MCP config.**

```json
{
  "mcpServers": {
    "testdino": {
      "url": "https://mcp.testdino.com"
    }
  }
}
```

**3. Reload the client and start a new chat.** The new chat matters because some clients attach MCP tools only when a chat is created. For that reason, opening a new chat is also TestDino's fix when the server connects but no tools show up.

**4. Verify access.** Send this prompt:

```text
Use the TestDino connector. Call health and tell me which projects I have access to.
```

A working connection should return three things: your identity, the scope of the connector, and the `projectId` values that you can use in later prompts.

**5. Fix what is missing.** If authorization fails, sign in with the correct TestDino account. If access to a project is missing, reconnect with a token that has the correct scope.